How long should the certificate last, and which names should it cover? A developer connecting Claude to a sailing club's private mooring tools has her certificate authority (CA) in `data/ca.crt` and `data/ca.key`, and needs the server certificate next.

For MCP tunnels on Claude Platform (research preview, access by request), the quickstart issues the proxy an RSA 2048 certificate valid for 90 days. Its common name is the tunnel domain held in `TUNNEL_DOMAIN`, and its alternative names are that domain and its wildcard. On macOS or Linux:

```bash
cat > data/tls.ext <<EOF
subjectAltName = DNS:${TUNNEL_DOMAIN},DNS:*.${TUNNEL_DOMAIN}
authorityKeyIdentifier = keyid,issuer
extendedKeyUsage = serverAuth
EOF

openssl req -newkey rsa:2048 -nodes \
  -keyout data/tls.key -out /tmp/server.csr \
  -subj "/CN=${TUNNEL_DOMAIN}"
openssl x509 -req -in /tmp/server.csr \
  -CA data/ca.crt -CAkey data/ca.key -CAcreateserial \
  -out data/tls.crt -days 90 -extfile data/tls.ext

chmod 644 data/tls.key
```

The closing `chmod 644` belongs to the macOS and Linux steps; the Windows PowerShell steps do not include it.